Claude Code users who want to know why a recent feature or improvement was built and how to adopt it, who want tips and tutorials based on the team's own daily workflows, or who want to hear questions answered live by the product's builders will find all three in one Anthropic session. Those three topics make up the agenda of "What We Shipped: Feature Updates, Tips, and Live Q&A with the Claude Code Team," the Claude Code team's webinar.